**Q: QuickDesign CLI, Meta side: what can it show me?**

The QuickDesign CLI's `meta` group deploys ads to Meta and provides analytics. Its viewing commands fall into four sets:

- **Connections:** `accounts`, `pages` and `pixels` show your connected ad accounts, Facebook pages and pixels.
- **Listings:** `campaigns [--account]` lists campaigns and `adsets` lists ad sets.
- **Performance analytics:** `insights`, `report` and `radar`. Add `--compute` to `radar` to get fresh grades.
- **Configuration:** `settings` shows the stored Meta account settings.

```bash
quickdesign meta accounts
quickdesign meta radar --compute
```

Deployment belongs to the same group, through `publish` and `publish-status`.